A knitting-pattern chat was built on Claude Opus 5.5 and now runs on Claude Fable 5.2 with the same system prompt. A user asks for a stitch count, then asks about sleeves. The first count was wrong, and the assistant moves on without mentioning it.

The developer should look for two sentences taken from the Prompting Claude Opus 5.5 guide, which offers them for chat system prompts. They tell the model to treat an earlier answer as done and to focus its thinking on the new message.

In Anthropic's testing at `high` effort, those sentences had two effects on Claude Fable 5.2. The model thought less on follow-up questions, and it became far less likely to point out mistakes in its earlier answers. Later steps in a pattern depend on earlier counts, so this product wants the model to keep re-examining them, and the lines should be left out.